**I added my web app to the allowed origins on my MCP server, yet the browser still blocks the requests. I thought allowing an origin turned on CORS?**

It doesn't. Accepting an origin on a Model Context Protocol (MCP) server only stops the server from rejecting requests that carry that `Origin` header. Cross-origin resource sharing (CORS) is separate, and MCP clients that run in a browser need the server to have CORS middleware as well.

That middleware has to do two things. It must answer preflight requests before authentication runs. It must also expose the `WWW-Authenticate` header, which is where a protected MCP server puts its `401` and `403` challenges. Keep the origin on your accepted list and add the middleware alongside it.